**Q: Stale feature flags everywhere. How does Commure clean them up with Claude?**

A: According to Commure's Tanay Tandon in "The Claude Code guide for startups" (August 20, 2026), one of the company's engineers invokes a Claude skill with an instruction along these lines:

```
for every feature flag already released to everyone, open a PR removing it and the associated code
```

The instruction covers only flags that have already been released to everyone. A person stays involved, because the engineer reviews what comes back. Tandon said the effect extends to migrations: ones "that used to eat a lot of dev cycles are now a plan and a fan out, done in a couple of hours."